**Reading a subsidiary's connectors from the parent**

Henrik administers Claude Enterprise for a holding company and wants each subsidiary's connected servers without juggling a key per subsidiary.

List Connectors (`GET /v1/organizations/connectors`, beta, Claude Enterprise only, header `anthropic-beta: ce-connectors-2026-09-16`) takes an `organization_id` parameter. With a `read:compliance_org_data` or `read:org_audit` key created for all of a parent organization's linked organizations, Henrik passes a child organization's UUID or `org_`-prefixed ID, and the call reads that child instead of the organization the key was created in. The `read:compliance_org_data` scope works only while the Compliance API is enabled.

A value in neither format returns 400. An organization that is not a child of the key's parent, or where the Connectors API is unavailable, returns 404. Any other key may pass only its own organization's ID; another returns 404. A key with no organization of its own must always pass `organization_id`.